Workspace scoping on Claude Platform means that each Claude API request executes in exactly one workspace and can reach only that workspace's resources. Organization-level requests, such as Admin API calls, are the exception. Ordinarily the type and scope of the Developer API key decide which workspace applies. On Claude Platform on AWS and on Claude Models on Google Cloud (Anthropic managed), those key types aren't used, and the request itself names the workspace.